The ClickFunnels connector for Claude lets a user hand everyday ClickFunnels tasks to Claude by asking for them. Its marketplace listing gives six examples of such requests: looking up contacts, reviewing store orders, checking funnel performance, updating course content, managing form submissions and drafting email campaigns. The listing adds "and more" after these, so the six are examples and do not form a complete set.